# Four Zoom UI Toolkit variables compared

Four named values appear in the environment-variables reference for the Zoom UI Toolkit (Video SDK), which belongs to the ui-toolkit skill of the partner-built Zoom plugin in Anthropic's knowledge-work-plugins GitHub repository. Three are standard `.env` keys, meaning settings written into the app's configuration file. The fourth is a runtime-only value, produced while the app is running.

| Name | Kind | Status | Purpose |
| --- | --- | --- | --- |
| `ZOOM_VIDEO_SDK_KEY` | Standard `.env` key | Required | Video SDK identity for token generation |
| `ZOOM_VIDEO_SDK_SECRET` | Standard `.env` key | Required | Server-side token/signature generation |
| `ZOOM_UI_TOOLKIT_BASE_URL` | Standard `.env` key | Optional | App base URL used by your token service |
| `VIDEO_SDK_JWT` | Runtime-only value | Generated server-side | Short-lived token returned to the browser |

The key and the secret are alike in being mandatory and in serving token generation, but the secret carries a warning. Because UI Toolkit depends on Video SDK auth, the plugin's reference says to "keep `ZOOM_VIDEO_SDK_SECRET` off the client."

Among the standard keys, `ZOOM_UI_TOOLKIT_BASE_URL` is the only one that a developer may omit. When it is used, its value is the origin of the developer's deployed app.

The sharpest contrast is between the secret and `VIDEO_SDK_JWT`. Both are involved on the server, yet only one of them travels. The secret is never meant to reach the client, whereas the JWT (JSON Web Token) is generated on the server precisely so that a short-lived token can be handed to the browser.